# Four mistaken assumptions about leaving Claude Haiku 3.5 and Claude Haiku 3

Teams moving Messages API code to Claude Haiku 5.5 can be misled by beliefs formed on older Haiku models.

**"The old model is still available on a cloud platform."** The retirement of Claude Haiku 3.5 and Claude Haiku 3 is not limited to the Claude API. Both are also retired on Amazon Bedrock and on Claude Models on Google Cloud (Google managed).

**"The existing `stop_reason` branches are enough."** The `stop_reason` field reports why a response ended. Code arriving from Claude Haiku 3.5 or Claude Haiku 3 must deal with `refusal` and with `model_context_window_exceeded` once it calls Claude Haiku 5.5. This Python sketch separates those values from the ones the code already handled:

```python
ADDED = {"refusal", "model_context_window_exceeded"}

def needs_new_branch(stop_reason):
    return stop_reason in ADDED
```

**"Tool arguments arrive without trailing whitespace."** Starting with Claude 4.5, models keep any trailing newline in a tool call's string parameters, and Claude Haiku 5.5 does so too. A dictionary lookup or equality check on such a string treats `"report.txt\n"` and `"report.txt"` as different values. Any code that matches these strings exactly must be adjusted to accept the newline.

**"A prompt that worked before will work unchanged."** Claude 4 and later models, including Claude Haiku 5.5, write in a more concise and direct style and depend on explicit direction. Prompts composed for Claude Haiku 3.5 or Claude Haiku 3 deserve a review as part of the move, with attention to anything they only imply.